**Q: An old internal script of ours spits out 1,024-bit RSA keys. Would one of those do for the `tls.key` on a Claude Enterprise MCP tunnel, or do I have to move to elliptic curves?**

A 1,024-bit key is too small, but you can stay with RSA. When you issue the server certificate for an MCP tunnel in Claude Enterprise, an RSA key needs 2,048 bits or more. The alternative is ECDSA, restricted to the named curves P-256, P-384, and P-521. Whichever type you pick, the key must be PEM-encoded and have no passphrase.